A global money account that sits on top of a company's ERP, paired with agents enforcing rules, policies and budgets on every payment, is how one Claude marketplace partner describes its offering. The areas it claims to orchestrate global money across are Cards, Expenses, Travel, Accounts Payable and Procurement. The company is Payhawk, which calls itself an AI-native spend management platform.